**Which deny rules can Claude see in Claude Code's auto mode?**

*Which settings are visible to Claude in auto mode? Does scope matter?*

It does, and it differs by rule type. Auto mode is Claude Code's mode in which a classifier reviews tool calls in place of routine permission prompts. The deny rules that Claude can read there include:

- `autoMode.hard_deny` entries (actions blocked even when the user asks for them) and `autoMode.soft_deny` entries (destructive actions that user intent can clear) in user settings and managed settings
- `permissions.deny` entries (tool-pattern blocks that run before the classifier) in user, project, and managed settings

Project settings are listed only for `permissions.deny`. Claude reads these rules so that it can avoid blocked actions, and it can quote them in replies, so none of them should contain secrets.